**Worked example: one Managed Agents session over two GitHub repositories (Ruby SDK)**

A team keeps its frontend and backend in separate GitHub repositories and wants a Claude Managed Agents session to have both mounted. Managed Agents calls in Ruby go through the beta namespace `client.beta`. A repository enters a session as a resource, meaning an entry in the `resources:` array given at session creation. The example assumes that an `agent`, an `environment` and a `vault` already exist.

Each repository gets its own hash with four keys: `type: "github_repository"`, `url`, `mount_path` and `authorization_token`.

```ruby
resources = [
  {
    type: "github_repository",
    url: "https://github.com/org/frontend",
    mount_path: "/workspace/frontend",
    authorization_token: "ghp_your_github_token"
  },
  {
    type: "github_repository",
    url: "https://github.com/org/backend",
    mount_path: "/workspace/backend",
    authorization_token: "ghp_your_github_token"
  }
]

session = client.beta.sessions.create(
  agent: agent.id,
  environment_id: environment.id,
  async_tools: {type: "enabled"},
  vault_ids: [vault.id],
  resources: resources
)
```

One session now mounts the frontend at `/workspace/frontend` and the backend at `/workspace/backend`. The token appears in both entries because it is a field of each resource.

The `vault_ids` argument does a different job. A vault is a store of credentials for MCP servers, and in this setup it holds the GitHub MCP credential. So a single `sessions.create` call carries two kinds of GitHub authentication: tokens written on the repository resources, and an MCP credential referenced through the vault's ID.

For a project with just one repository, the array shrinks to a single entry, such as `url: "https://github.com/org/repo"` with `mount_path: "/workspace/repo"`.